# Troubleshooting Briefing: Zoom Team Chat Authentication Pitfalls

The Zoom plugin is a partner-built Claude plugin for planning, building and debugging Zoom integrations, published in Anthropic's knowledge-work-plugins GitHub repository. Its team-chat skill names several common authentication pitfalls, and they make a usable set of checks for an integration that fails.

**"Invalid access token" on a Team Chat API call.** The Team Chat API is Zoom's user-level chat API, and its calls require a user token with the right scopes, meaning the named permissions attached to the token. The skill says that this error is almost always a matter of missing scopes or the wrong app type, so those two causes are the ones to inspect first.

**A chatbot built on Server-to-Server OAuth.** The skill states that this kind of OAuth is not a fit for Zoom Team Chat chatbot features.

**A bot app without `imchat:bot`.** The Chatbot API, Zoom's bot-level chat API, has `imchat:bot` as its typical "scope". The app gains it when the Chatbot feature is enabled on the Zoom app, so check whether that feature is turned on.

**Swapped OAuth URLs.** Zoom splits OAuth across two addresses, which the skill calls easy to mix up:

- `https://zoom.us/oauth/authorize` handles the authorize step.
- `https://zoom.us/oauth/token` handles the token step, whichever grant type is in use.

Since the token address covers all grant types, it is the same for a user-level integration on User OAuth (authorization code) and for a bot-level integration on client credentials.